An accountant who moved into equity research has already typed four years of a retailer's numbers into a workbook. She would rather not have them pulled from the filings again. The initiating-coverage skill in Anthropic's financial-services repository has Claude select between two approaches before starting Task 2 (Financial Modeling).

Option A, the most common, extracts 3-5 years of data from a 10-K or financial statements. When extracting, the skill requires pulling all line items from the three financial statements: income statement, cash flow and balance sheet.

Option B uses pre-extracted financials from the user. Its checks are that the historical financials file was received and that it contains income statement, cash flow and balance sheet data for 3-5 years. Her four years fall within that range, so Option B fits as long as her workbook holds all three statements.